Fan-forum house rules keep leaking into the answers of a board-game rules assistant built on Claude Managed Agents. Its developer discards unwanted links after each run, but by then the agent has already read those pages.

Claude Managed Agents gained a direct control on August 19, 2026: developers could restrict which sites an agent's `web_search` and `web_fetch` tools reach. The settings go on each tool's entry in the `configs` array of `agent_toolset_20260401`. Setting `allowed_domains` names the sites the tool may reach, which suits a short list of publisher sites. Setting `blocked_domains` instead names the sites to shut out, such as the forums.

The same release gave each tool one further setting: `web_fetch` accepted `max_content_tokens`, and `web_search` accepted `user_location`. Because the restriction sits on a tool's own entry, the developer sets it on both the `web_search` entry and the `web_fetch` entry.